`limit` controls how many results arrive per page when listing through the Spend Limits API for Claude Enterprise, and it does not cap the total. The Anthropic SDK and the `ant` CLI request further pages on their own as you move through the results. In this Python SDK example, which uses the beta namespace, the loop continues past the first 20 rows whenever more exist:

```python
effective_limits = client.beta.organization.spend_limits.effective.list(limit=20)

for effective_limit in effective_limits:
    print(effective_limit.period_to_date_spend)
```